# Worked example: one ratio and one month column in five dialects

An analyst needs the month of `date_col` next to the ratio of `a` to `b`, where `b` may be zero. The syntax below comes from the SQL dialect reference in the data-context-extractor skill, which belongs to the data plugin of Anthropic's knowledge-work-plugins repository. Safe division means dividing in a way that handles a zero divisor.

In BigQuery, the column comes first in `DATE_TRUNC`, the table name sits in backticks, and `SAFE_DIVIDE` returns NULL instead of an error:

```sql
SELECT DATE_TRUNC(date_col, MONTH), SAFE_DIVIDE(a, b)
FROM `project.dataset.table`
```

Snowflake puts the quoted unit first. `DIV0(a, b)` returns 0, and the reference says that `DIV0NULL(a, b)` returns NULL:

```sql
SELECT DATE_TRUNC('MONTH', date_col), DIV0(a, b)
FROM DATABASE.SCHEMA.TABLE
```

PostgreSQL/Redshift writes the unit as `'month'`, names tables in lowercase by convention, and guards the divisor with `NULLIF`:

```sql
SELECT DATE_TRUNC('month', date_col), a / NULLIF(b, 0)
FROM schema.table
```

Databricks/Spark SQL can use `TRY_DIVIDE(a, b)` or `a / NULLIF(b, 0)`. The three-part name is the Unity Catalog form, and `schema.table` is the alternative:

```sql
SELECT DATE_TRUNC('MONTH', date_col), TRY_DIVIDE(a, b)
FROM catalog.schema.table
```

MySQL truncates through `DATE_FORMAT` and divides safely by hand, with `IF` or with `a / NULLIF(b, 0)`:

```sql
SELECT DATE_FORMAT(date_col, '%Y-%m-01'), IF(b = 0, NULL, a / b)
FROM `database`.`table`
```

If the data holds timestamps, time zones enter the query. BigQuery has `TIMESTAMP_TRUNC()` and keeps times in UTC by default. Snowflake separates `TIMESTAMP_NTZ`, which has no timezone, from `TIMESTAMP_TZ`, which has one. Conversion is written `AT TIME ZONE 'UTC'` in PostgreSQL/Redshift and `CONVERT_TZ()` in MySQL.